A data engineer's Python agent splits a migration among subagents, and the debug output is a jumble. He cannot tell which session, directory or subagent produced a given tool call.

Claude Agent SDK hooks, the callbacks that run on agent events, carry this in their input data. All hook inputs share `session_id`, `cwd` and `hook_event_name`. Hooks on tool calls also receive `agent_id` and `agent_type` when they fire inside a subagent. Since those two fields come with subagent tool calls rather than with every input, he reads them with `.get`:

```python
async def trace(input_data, tool_use_id, context):
    print(
        input_data["session_id"],
        input_data["cwd"],
        input_data["hook_event_name"],
        input_data.get("agent_id"),
        input_data.get("agent_type"),
    )
    return {}
```

He registers `trace` on a tool event such as `PreToolUse`, where returning `{}` makes no decision and leaves the normal permission flow in place.